The Read tool in Claude Code has page images for PDFs, and version 2.1.335 (December 3, 2026) changed when other code should use them. Hooks and scripts should read those images while the Read call is running, or while the `PostToolUse` hooks that the call waits for are running. They should not try to read them later.